**Checklist: trying a dream's output next to the original memory**

A cautious rollout compares the old memory with the new before switching. Dreams in Claude Managed Agents (research preview) suit this, because a dream, the asynchronous job that reorganizes a memory store using past sessions, writes to a separate output store and never deletes or modifies its inputs.

- **Leave the inputs in place during the run.** Nothing shields them while the dream is `pending` or `running`, as the 400 guard applies only to archiving the dream. Retiring the old store early, by archive or delete, ends the dream with `input_memory_store_unavailable`. Removing an input session ends it with `input_session_unavailable`.
- **Wait for `completed`.** At that status the `memory_store` entry in `outputs` refers to a fully populated store.
- **Review it.** The output is an ordinary memory store in the workspace, visible in the Claude Console and through the Memory Stores API.
- **Start trial sessions.** The Python code below creates one session on the original store (`store_id`) and one on the dream's result.

```python
output_store_id = next(
    output.memory_store_id for output in dream.outputs if output.type == "memory_store"
)

for candidate in (store_id, output_store_id):
    session = client.beta.sessions.create(
        agent=agent_id,
        environment_id=environment_id,
        resources=[{"type": "memory_store", "memory_store_id": candidate}],
    )
```

- **Pick an outcome.** Future sessions can take the output store as a `memory_store` resource in place of the input store or alongside it. To reject the output, delete or archive that store.
- **Handle the dream record separately.** Archiving the dream removes it from default list responses and keeps it readable by ID, but the output store is unaffected.